A preview comes first, then the user's confirmation, and only after that is an invoice, estimate or payment link created and sent, or a bill, expense or payment recorded. This is how a Claude marketplace listing describes these bookkeeping actions, and it says the preview and confirmation always apply. The listing is for the Intuit QuickBooks plugin, which brings QuickBooks Online bookkeeping into Claude.